The head of a marketing department asks an IT administrator which chat projects were busy on a given day, which teams or people drove that activity, and who set each project up.

Three types in the Claude API's beta Analytics API cover the request. `BetaAnalyticsProjectActivity` holds per-project activity data for a given day. `BetaAnalyticsProjectGroupBy` is the dimension for grouping chat project activity, and it takes one of two values:

```
BetaAnalyticsProjectGroupBy = "rbac_group_id" or "user_id"
```

Grouping by `"rbac_group_id"` splits activity by group, and grouping by `"user_id"` splits it by user. For the last part of the question, `BetaAnalyticsProjectCreatorActor` describes the user who created the project, identified by user ID and email address, so the administrator can name each project's creator.